`tool_results` is the list at the center of manually answering parallel tool calls with the Claude API Python SDK. It holds one `tool_result` dictionary per call and becomes the content of a single user message, placed after the assistant's `response.content`. A second `client.messages.create` call with the same `tools` fetches the final response. Below, `response`, `messages` and `tools` come from the first request, and `run_tool` is the application's own function.

```python
tool_uses = [block for block in response.content if block.type == "tool_use"]

tool_results = []
for tool_use in tool_uses:
    result = run_tool(tool_use.name, tool_use.input)
    tool_results.append(
        {"type": "tool_result", "tool_use_id": tool_use.id, "content": result}
    )

messages.extend(
    [
        {"role": "assistant", "content": response.content},
        {"role": "user", "content": tool_results},
    ]
)

final_response = client.messages.create(
    model="claude-opus-5-6", max_tokens=1024, messages=messages, tools=tools
)
```